**Got a snippet for the email comparison in Sign in with Claude? Python.**

```python
import string

A_TO_Z = str.maketrans(string.ascii_uppercase, string.ascii_lowercase)

def same_address(stored: str, claim: str) -> bool:
    return stored.translate(A_TO_Z) == claim.translate(A_TO_Z)
```

Run it on each address that your case-insensitive lookup returns, against the ID token's `email` claim. It follows the two comparison rules of Sign in with Claude (beta). First, lowercase only the letters A to Z in both addresses, since a built-in case function might change other letters as well. Second, require the whole addresses to be identical, without removing dots or anything after a `+`. So `Rin@example.com` matches `rin@example.com`, while `rin+news@example.com` matches neither.